The `RotateWebhookSecret` action, written `aws-external-anthropic:RotateWebhookSecret` in an AWS IAM policy, controls who can regenerate a webhook's signing secret on Claude Platform on AWS. It maps to a single route:

```text
POST /v1/webhooks/{id}/regenerate_signing_secret
```

None of the patterns `Create*`, `Update*` or `Delete*` match this action name. If a policy's deny statement lists only those wildcards, secret rotation stays allowed, so blocking it requires denying `RotateWebhookSecret` as well.